# Where Claude Code's Bash sandbox ends

Bash sandboxing is a Claude Code feature in which the operating system limits where Claude's shell commands can write files and which network hosts they can reach. Its scope is narrower than the whole session. It covers the shell commands Claude runs with the Bash, PowerShell, and Monitor tools, together with the programs those commands start. Three groups of activity fall outside that scope.

The first group is Claude's other tools. File and web tools such as Read, Edit, Write, WebFetch, and WebSearch run outside the sandbox and follow your permission rules. Apps that Claude controls through computer use are unsandboxed as well, and so are the git commands Claude Code runs for features such as worktrees.

The second group is programs configured in Claude Code, which can run with the same access you have on your computer. Examples are command hooks, local MCP servers, plugin LSP servers and monitors, mods, your status line command, and your `apiKeyHelper` script.

The third group is shell commands that run unsandboxed even though sandboxing is turned on. These include commands you exclude, commands Claude retries outside the sandbox, commands you type after `!` at the Claude Code prompt, and commands Claude runs when sandboxing fails to start.

All three lists are examples, so none of them should be read as complete. A person who wants to limit the tools and commands that run outside the sandbox needs a boundary around Claude Code itself. The way to get one is to run Claude Code (local mode) in a container or virtual machine that has a network allowlist.